**Adapting tools for custom Windows automation**

Custom automation workflows and AI integrations are the two cases for which one Claude marketplace plugin invites changes to its tools. Its listing claims that those tools are easy to adapt or to extend. The plugin making this claim is Windows-MCP, an open-source project that acts as an MCP server between large language models and the Windows OS.